Priya, a systems administrator at a university research lab, has been told to stop Claude Code on the lab's Linux workstations from sending operational data to Anthropic. She needs the exact text to hand to her configuration scripts.

A managed settings file does the job, because Claude Code applies managed settings, the ones an organization deploys, above a developer's own values. This JSON turns telemetry off for everyone the policy reaches:

```json
{
  "env": {
    "DISABLE_TELEMETRY": "1"
  }
}
```

The variable sits inside the `env` block, and its value is the quoted string `"1"`. On Linux and WSL, Priya saves the file as `/etc/claude-code/managed-settings.json`. She then runs `/status` in Claude Code on one workstation and looks for `Setting sources: Enterprise managed settings (file)`. The same variable also ends feature-flag fetching and the usage data for the organization's analytics dashboard for those users.